Suppose a proposal to change the Model Context Protocol (MCP) has found a sponsor and is being reviewed informally. Among the eight statuses that a Specification Enhancement Proposal (SEP) can carry, this situation matches Draft. The sponsor is part of the definition: a SEP that lacks one and is closed after 6 months is labeled Dormant instead. Informal review plus sponsorship is what the Draft label records.